**Q: New to this. What actually is a "subagent" if I'm just calling the Claude API directly?**

It is simply a second messages loop nested inside your program, with a context of its own. Your main loop, called the orchestrator, hands it a task. The subagent then makes its own tool calls, absorbs whatever bulky tool results come back, and returns a single line to the orchestrator.

The benefit lies in where the big data ends up. Suppose a claims agent needs a statistic from a very large precedents ledger. If a subagent does the lookup, the ledger sits only in the subagent's context and never enters the orchestrator's. The cost of that isolation is that the subagent starts from a fresh prefix and shares no cache with its parent.